A coffee roaster's subscribers want to ask a chat assistant how many reward points they have. The balance comes from the company's own database and a tangle of old bonus rules, and the developer wonders whether all that code has to be explained to the model.

None of it does. On the Claude API, application-specific logic is reached through a user-defined tool, the category behind the vast majority of tool-use traffic. The developer writes a schema for a points lookup, runs the code when Claude calls it and returns the result. The operation can be a database query, an HTTP call, a file write or whatever else the tool does.

Claude never receives the implementation. It gets only the schema that the developer provided and the result that came back, so the bonus rules can stay as they are inside the roaster's code.